**Authorizing a Zoom App without leaving Zoom**

Keeping a user inside Zoom during authorization takes three frontend steps. The app asks its backend for a `codeChallenge` and a `state`. It registers a listener for the `onAuthorized` event that forwards `event.code` and `event.state` to the backend. Last, it starts the authorization:

```javascript
zoomSdk.addEventListener('onAuthorized', async (event) => {
  await fetch('/api/auth/token', {
    method: 'POST',
    headers: { 'Content-Type': 'application/json' },
    body: JSON.stringify({ code: event.code, state: event.state })
  });
});

await zoomSdk.authorize({ codeChallenge, state });
```

No browser redirect occurs. The partner-built Zoom plugin for Claude calls this In-Client OAuth in its Zoom Apps SDK OAuth reference.